Set the Claude Agent SDK beside the Messages API and two jobs change hands. The agent loop, which a Messages API developer has to write, is provided by the SDK. Tool execution is also provided by the SDK, whereas a Messages API developer runs their own tools. One responsibility stays with the developer after moving to the Claude Agent SDK: the loop and tool execution run in a process that the developer operates, not one that Anthropic hosts.